**Q: Do I still have to keep my own messages array and track response IDs when I use the Claude SDK's message thread helper?**

The helper tracks both and lets you read them. Message threads (beta on the Claude API) continue a conversation from the previous response's `id`, and the helper exposes that state:

| SDK | Full conversation | `id` the next turn continues from |
| --- | --- | --- |
| Python, Ruby | `thread.messages` | `thread.previous_message_id` |
| TypeScript | `thread.messages` | `thread.previousMessageId` |
| C# | `thread.Messages` | `thread.PreviousMessageID` |
| Go | `thread.Messages()` | `thread.PreviousMessageID()` |
| Java | `thread.messages()` | `thread.previousMessageId()` |
| PHP | `$thread->messages()` | `$thread->previousMessageId()` |

Watch the capitalization: C# and Go end the name in `ID`, while TypeScript, Java, and PHP use `Id`.